An invoice estimator for a wedding-planning chatbot has one rate table for Claude Sonnet 5, and the developer wonders how many rows need rewriting for Claude Sonnet 5.5. Only one row differs between the two models. Claude Sonnet 5.5 charges the same as Claude Sonnet 5 for everything except cache reads, which cost half as much. A cache read is how prompt caching bills prompt content reused from an earlier request, such as the conversation so far. Claude Sonnet 5.5's cache reads cost $0.20 USD per million tokens at launch, and Anthropic's SWE-bench Pro caching factors also price them at $0.10 USD per million tokens. The estimator therefore needs a separate cache-read rate for each model. The price difference reaches the chatbot only through prompt caching, so that feature has to be turned on.